A batch of patent abstract rewrites hit the main model's ceiling sooner than planned, although many of the finished rewrites came from the backup model. The developer had assumed that declined tries were free of quota.

They aren't. In Claude API server-side fallback (beta header `server-side-fallback-2026-07-01`), each attempt that runs counts against its own model's rate limits, including an attempt that declined. If `claude-fable-5` declines and `claude-opus-4-8` answers, each model's limits take its own attempt, and both appear in `usage.iterations`, as a `message` entry and a `fallback_message` entry. An attempt that a rate limit blocks is counted as one request and uses no tokens. A turn served by sticky routing, which goes straight to the fallback model that answered earlier in the conversation, counts only against that model's limits. The pipeline's pacing should tally attempts per model rather than finished responses.